Every turn, a fitness-coaching app stamps the current time into the conversation's first user message. Nothing went wrong on Claude Haiku 4.5, and the developer wonders whether moving to Claude Haiku 5.5 is safe.

It may not be. Claude Haiku 5.5 runs the preserved-thinking prefix check, which tests whether the conversation before a replayed `thinking` block is unchanged. Claude Haiku 4.5 does not run it, so the rewritten message never mattered there.

On 2026-10-14, an edited history sent to Claude Haiku 5.5 was observed to give three outcomes, depending on `prefix_mismatch_behavior`:

- With `"error"`, the request returned a 400.
- With `"drop_block"`, the block was dropped with reason `prefix_binding_mismatch`.
- With the field unset, a `thinking_mismatch_allowed` entry recorded the failure.

The developer can stop rewriting the first message and append the time in each new turn.